Priya, a platform administrator at a logistics company, had just finished entering her team's encryption key settings in their Anthropic organization. She had no proof that the settings pointed at a working key, and her plan was to reread every value by eye and hope for the best.

The Claude API has a direct check for this: the Validate External Key endpoint. An external key config tells Anthropic which key in the customer's KMS (key management service) to use, and this endpoint validates that config against the KMS itself. Priya sends a POST request, putting the key's ID in the path:

```
POST /v1/organizations/external_keys/{external_key_id}/validate
```

The method is POST, and the path ends in `/validate`. Because the check runs against her company's actual KMS, Priya learns whether the configured key works instead of relying on proofreading.